Customers of a hosted coding workspace keep pressing cancel because the agent, built on Claude Fable 5.2, runs tool after tool without a word. The team controls the loop that sends tool results back, and their platform supports mid-conversation system messages.

That loop, the harness, can prompt an update. It counts consecutive tool-calling steps that give the user nothing to read, with `display` set to `"updates"` (beta) or `"summarized"`. After several in a row, it appends this reminder after the latest tool results:

```text
The user hasn't heard from you in a while: say in a few words what you're doing, then continue.
```

The reminder is a turn-scoped system message (`clear_at: "next_user_message"`, beta, `mid-conversation-system-clear-at-2026-08-21` header) and stays in `messages` afterward. In Anthropic's testing on multi-turn coding tasks, it roughly halved the longest silent stretch without a noticeable increase in tokens or time.